**Is there a trick to send some turns to an older Claude model and still have it use the newer model's thinking?**

There isn't, if the older model cannot read those blocks: the Claude API drops them for that turn and reports `model_binding_mismatch`. You have two options, and the product decides between them. When the reasoning matters on those turns, keep the conversation on the model that produced it and change models only at conversation boundaries. When having the older model on those turns matters more, accept that they run without the newer reasoning. In both designs, keep sending the same `messages` with thinking blocks included, since removing them loses the reasoning for good when the conversation returns to the newer model.